**Q: I want Claude Code to keep no history at all. Can I just set the retention to 0 days?**

No. The setting that controls retention is `cleanupPeriodDays`, and its minimum is 1. A value of `0` fails with a validation error. The shortest valid choice looks like this:

```json
{
  "cleanupPeriodDays": 1
}
```

If you leave it unset, the default is 30 days. Claude Code automatically deletes session data under `~/.claude`, such as transcripts, file history, plans, debug logs and caches, once it is older than that period. Deletion only happens when Claude Code can safely determine the retention period. The same age cutoff also decides when orphaned worktrees are removed automatically, so changing the value affects those as well.